**Troubleshooting: missing modules, databases and browsers in a Claude Managed Agents cloud sandbox**

These entries cover `cloud` environments in Claude Managed Agents (beta), where the agent runs in an Anthropic-managed container.

**pandas will not import under `python3.13`.** The pre-installed Python libraries belong only to the default `python3` interpreter, which is 3.11. NumPy, pandas, Matplotlib, openpyxl, python-docx, python-pptx and pypdf are not set up for the other versions. Run the script with `python3`.

**`psql` or `redis-cli` cannot connect to a local server.** PostgreSQL 16 and Redis 7 are both installed as server plus client, but neither server runs by default. Start the server before connecting. SQLite is also available, through language bindings such as Python's `sqlite3` module.

**The shell cannot find Chromium.** The browser is located at `/opt/pw-browsers/chromium`, and it is not on `PATH`. The pre-installed Playwright packages, the browser automation library for Python and Node.js, do not need it there. The sandbox sets `PLAYWRIGHT_BROWSERS_PATH` to `/opt/pw-browsers`, and they locate Chromium with no configuration. The Python package is installed for `python3`.

**Playwright stopped finding its browser after an upgrade.** A different Playwright version looks for a browser build that the sandbox does not contain. Go back to the pre-installed package.

**A Firefox or WebKit test does not launch.** Neither browser is installed. Point the test at Chromium.